**Q: Now that my MCP tool has an interactive UI, I can delete the text it used to return, can't I?**

Keep it. A tool with an MCP App (interactive UI rendered inside a Claude conversation) returns two things for two audiences. The `content` text stays for hosts that don't render UI, and the `structuredContent` object is what the UI reads. In the JavaScript MCP Apps quickstart (`@modelcontextprotocol/ext-apps` 1.x), the `roll_dice` handler returns a text summary of the roll, plus the `sides`, `count`, `rolls` and `total` values that the UI uses to draw the dice:

```js
async ({ sides, count }) => {
  const rolls = Array.from({ length: count }, () => 1 + Math.floor(Math.random() * sides));
  const total = rolls.reduce((a, b) => a + b, 0);
  return {
    content: [{ type: 'text', text: `Rolled ${count}d${sides}: [${rolls.join(', ')}] total=${total}` }],
    structuredContent: { sides, count, rolls, total },
  };
}
```